**`AUTHRET_SUCCESS` and `AUTHRET_KEYORSECRETEMPTY`**

`AUTHRET_SUCCESS` and `AUTHRET_KEYORSECRETEMPTY` are values of `AuthResult`, the result that the Zoom Windows SDK passes to the `onAuthenticationReturn` callback. The Zoom plugin's table of these codes lists `AUTHRET_SUCCESS` as 0, meaning authentication succeeded and the app can continue to join the meeting. It lists `AUTHRET_KEYORSECRETEMPTY` as 1, meaning the SDK Key/Secret is empty, and the suggested response is to check the JWT token.